**Grouping cloud sessions by cost code**

To group Claude Enterprise remote sessions by cost code, read the labels their owners applied. Only eligible organizations have the feature, and only sessions outside a project can be labeled. The Claude Compliance API supplies them whether you list sessions or fetch a transcript, in the format chats use. Plan for a 503 with backoff retries, because failing to read one session's labels fails the entire call. The object is `tags`, found at `session.tags` in a transcript response for that session's current values.